A car-rental company's damage-report assistant presents Okta tokens to reach the Claude API. Its maintainer wants Anthropic to turn away any token that was minted with another recipient in mind, even when the right app requested it.

The `audience` field of a Workload Identity Federation rule covers this. A federation rule's `match` block lists what an Okta JWT must carry before it is exchanged for an Anthropic access token, and a token's intended recipient is its `aud` claim.

Two settings have to agree. On the Okta custom authorization server, the audience is set to `https://api.anthropic.com`, the fixed value Anthropic validates `aud` against. In the rule, the same value is pinned beside the app's Client ID:

```json
"match": {
  "subject_prefix": "0oa1b2c3d4e5f6g7h8i9",
  "audience": "https://api.anthropic.com"
}
```

Anthropic then rejects tokens issued for a different audience.